**Spend cap above the Monthly spend limit**

An app's spend cap in Linked billing (Claude Platform, beta) is a US dollar amount that limits what that single app can bill a customer each month. It may be set higher than the customer organization's **Monthly spend limit**, a separate setting that covers all of the organization's usage and lives under Spend limits at `https://platform.claude.com/spending/spend-limits`. Either one can refuse the app's billed requests, and the error in both cases is `linked_organization_spend_limit_reached`.